The client is connected to Anthropic, yet a request through your Claude Enterprise MCP tunnel failed. Routing to the MCP server comes last in the order of checks, so the next thing to examine is whether Anthropic and the proxy completed their TLS handshake. On Helm, print the proxy's last 15 minutes:

```bash
kubectl -n mcp-tunnel logs -l app.kubernetes.io/component=gateway -c mcp-proxy --prefix --tail=-1 --since=15m
```

A failure at this stage is logged as `tls handshake failed` or `refused inner TLS handshake`. For a research preview tunnel, the check holds from release 3.0.0.